**Reading the caller's token in a Python upload handler**

Code in a Python Claude connector that handles uploads through the experimental `io.modelcontextprotocol/files` MCP extension obtains the validated token by calling a function from the SDK (`mcp` 2.3.0):

```python
from mcp.server.auth.middleware.auth_context import get_access_token

token = get_access_token()
```

What it reads is the `AccessToken` produced when the token passed a check that you wrote. The check yields `None` if the token has expired, is invalid, or was issued for a different server. In Anthropic's sample, it is the async `verify_token` method of an object named `TOKEN_VERIFIER`.